**`BalanceIdStatus` in Infor M3**

`BalanceIdStatus` is the field on an Infor M3 stock balance that carries inspection status, as the Claude for Manufacturing plugin reads it. A value of `1` means under inspection, `2` means approved and `3` means rejected. The plugin's ERP connector file says that stock under inspection is not available stock, and that containment for an NCR (nonconformance report) reads it as already held.